Anthropic's pdf skill, part of the GitHub repository anthropics/skills, password-protects PDFs with the Python library pypdf. It copies every page into a `PdfWriter`, calls `writer.encrypt("userpassword", "ownerpassword")` with a user password and an owner password, and then writes the file.

```python
from pypdf import PdfReader, PdfWriter

reader = PdfReader("input.pdf")
writer = PdfWriter()

for page in reader.pages:
    writer.add_page(page)

writer.encrypt("userpassword", "ownerpassword")

with open("encrypted.pdf", "wb") as output:
    writer.write(output)
```